**Is there one pattern behind the cases where Claude Sonnet 5.5 mistakes legitimate text for prompt injection?**

Yes: text that arrives right after tool results. Three things can put it there. One is a token countdown that your harness adds after every tool result. Another is instructions or context that the harness adds after the results on each step. The third is letting users send messages while the model is partway through a multistep turn.

These differ in how often they occur. A countdown or per-step instructions can land in that position on every tool call, while an occasional one-turn reminder, such as a nudge to update the user, shows up far less often. If Claude Sonnet 5.5 still reacts to your reminder as if it were injected, send it less often.